Every morning, the owner of a small online shop opens Slack, then Gmail, then each of his ad accounts before he knows what needs attention first. He wants that picture ready before he starts.

One of the demos in Anthropic's on-demand webinar "How Anthropic's marketing team uses Claude Cowork" matches his problem. It is a morning briefing built in Claude Cowork, and Austin Lau of Anthropic's growth team runs it as one of his weekly workflows. The briefing is scheduled. It pulls from Slack, Gmail, and the user's ad platforms overnight, so the day's priorities are waiting when the user sits down to work.